Reviewing a pull request, fixing it, and deciding whether it is ready to merge are the three jobs Anthropic brought together in one product on November 23, 2026. Each team writes the policies that govern what counts as ready, chooses where the product operates, and determines which changes require a human. The product, released in beta on that date, is called Claude Ship.